Kwame builds an agent that enters orders on a wholesale portal. To avoid duplicating code, he made one driver action reuse his click logic by building a fake tool call and passing it to `this.toolResult()`. Now the agent hangs at that step with no error.

In the Anthropic TypeScript SDK's beta browser toolset (`browser_toolset_20260801`), calling `run` or `toolResult` from inside a member makes the call wait on itself. A member is one of the driver's action methods, such as `left_click` or `form_input`, in a subclass of `BetaAbstractBrowserToolset20260801`. When one member needs another, it calls that member's method directly:

```ts
// inside another member; clickInput is a Beta.BetaBrowserLeftClickInput
await this.left_click(ctx, clickInput);
```

`toolResult` belongs outside the driver's members, in a manual loop that answers the model's browser `tool_use` blocks.